Gareth administers developer tooling at a logistics company. Five teams have each packaged their own Claude Code customizations, and he tracks them in a spreadsheet, answering chat messages about where to find which bundle.

A marketplace fits his role. In Claude Code, marketplaces host and distribute collections of plugins. A plugin is the bundle itself, a shareable set of Claude Code extension features, and a marketplace is where a group of such bundles is hosted and handed out.

The two divide the work. Each team uses a plugin to bundle and share its feature set, and Gareth uses a marketplace to gather those five plugins into one collection for distribution. They also have separate guides: the marketplaces guide gives him setup instructions, examples and configuration options for hosting, while the plugins guide does the same for teams building the bundles.